Claude Code on the web runs in the browser at claude.ai/code and needs no local setup. It suits kicking off long-running tasks and checking back when they are done, working on repos that you don't have locally, and running multiple tasks in parallel. It is available on desktop browsers and in the Claude app for iOS and Android, and it works with a Claude subscription.